`/write-query` is a skill, named `write-query` in its definition file, in the Data Analyst plugin of Anthropic's GitHub repository anthropics/knowledge-work-plugins. It takes a natural-language description of the data a user needs and writes a SQL query for it, optimized for that user's SQL dialect and following best practices. The command accepts one argument, the description itself:

```
/write-query <description of what data you need>
```